Should a script that sends many prompts to Claude wait and try again, or report a credentials problem? The thrown class answers that in the TypeScript SDK. If the API rate limited the request, retrying later is the right response, and the error is an `Anthropic.RateLimitError`. If the key is invalid, the error is an `Anthropic.AuthenticationError`. Each is detected with `instanceof` and not by reading message text.

```typescript
function classify(error: unknown): string {
  if (error instanceof Anthropic.RateLimitError) return "retry later";
  if (error instanceof Anthropic.AuthenticationError) return "invalid API key";
  return "other";
}
```